# Availability and BAA coverage under the HIPAA configuration

A Business Associate Agreement (BAA) is the agreement under which Anthropic covers its HIPAA-ready services. In a Claude Enterprise organization, a setting called the HIPAA configuration extends that agreement to Claude Code (local mode) and Cowork (local mode). A session is in local mode when it runs on a member's own computer in one of exactly three places: Claude Code in the terminal, Claude Code in the Code tab of Claude Desktop, or Cowork in Claude Desktop.

Once the configuration is applied, every Claude Code and Cowork feature has two separate ratings. One says whether members can use the feature, and the other says whether the BAA covers it. Both need checking, since a feature that works may still fall outside the agreement. Protected health information (PHI) belongs only in features rated Covered.

**Availability** takes one of three values:

- **Available:** Members can use the feature with no action from an Owner. A feature that lives inside Cowork or the Code tab becomes available after an Owner turns on Cowork or the Code tab.
- **Off until an Owner turns it on:** The feature starts disabled, and an Owner can enable it in **Organization settings**.
- **Not available:** The feature is off, and no setting enables it.

**Coverage** also takes one of three values:

- **Covered:** The BAA applies, so members can process PHI with the feature.
- **Not covered:** Members can use the feature, either immediately or after an Owner enables it, but the BAA doesn't apply and PHI must stay out.
- **Not available:** The feature can't be used while the HIPAA configuration is applied, so coverage never becomes a question.